# Runbook: smoke-testing Claude API access from a fresh machine

Run these steps in bash, with `curl` and `jq` installed, to confirm that a host can reach the Claude Messages API.

**1. Load the key.** Raw HTTP calls authenticate with the `x-api-key` header, which the command below fills from an environment variable.

```bash
export ANTHROPIC_API_KEY="your-api-key"
```

**2. Send a minimal request and keep the reply.** Next to the key, the call sets the version header `anthropic-version: 2026-10-21` and marks its body as JSON with `Content-Type: application/json`.

```bash
response=$(curl -s https://api.anthropic.com/v1/messages \
  -H "Content-Type: application/json" \
  -H "x-api-key: $ANTHROPIC_API_KEY" \
  -H "anthropic-version: 2026-10-21" \
  -d '{"model":"claude-opus-5-6","max_tokens":16000,"messages":[{"role":"user","content":"Hello"}]}')
```

**3. Print the greeting.** The `content` field is an array of blocks, so select by type. This filter returns the first text block only:

```bash
echo "$response" | jq -r 'first(.content[] | select(.type == "text")).text'
```

To see all text blocks, use `jq -r '.content[] | select(.type == "text") | .text'`.

**4. Record token usage.** This non-streaming reply holds both counts under `usage`.

```bash
input_tokens=$(echo "$response" | jq -r '.usage.input_tokens')
output_tokens=$(echo "$response" | jq -r '.usage.output_tokens')
```

**5. Check string values for stray quotes.** If a string prints wrapped in quotation marks, the `-r` flag is missing. That flag makes `jq` drop the surrounding JSON quotes, as in `stop_reason=$(echo "$response" | jq -r '.stop_reason')`.